`OTEL_LOG_TOOL_DETAILS=1` is a telemetry setting in Claude Code, Anthropic's agentic coding tool, and its effect was widened in version 2.1.273. With that change, the setting also includes real names on cost and token metrics for four kinds of component: agents, skills, plugins and MCP servers.

```bash
OTEL_LOG_TOOL_DETAILS=1
```